A market research agent built on Claude calls a tool that returns very long page dumps. While reading a transcript in the eval report, its developer sees one tool result cut off partway. He begins to check whether his tool is truncating output.

The cut may come from the report itself. In the hillclimb eval report tooling, `report.html` carries an embedded copy of the eval data, and tool payloads larger than 24 KB are clipped in that embed. A clipped payload comes with a pointer to the trace file.

So before changing his tool, the developer should check whether the payload exceeds 24 KB and carries that pointer, then follow it to the trace file to examine the result. A 60 KB page dump, for example, is over the threshold and appears clipped in the embed.